# Troubleshooting: the MCP tunnel looks healthy, but every request fails

**Applies to:** Claude Enterprise MCP tunnels whose server certificate you issued from your own certificate authority (CA).

**Symptom:** The tunnel stack shows nothing wrong, yet each request fails. This is how an untrusted certificate presents itself, because the proxy cannot tell that the tunnel rejects the certificate. Work through these causes.

**Has the server certificate expired?** Nothing renews a certificate that you issued, and expiry makes requests fail. Renew it. If the setup component issues your server certificate, check that renewal runs instead.

**Is the CA active on the tunnel?** Print the SHA-256 fingerprint from the directory that holds `ca.crt`:

```bash
openssl x509 -in ca.crt -noout -fingerprint -sha256 | cut -d= -f2 | tr -d : | tr A-F a-f
```

An Owner then searches for that value under **Certificates** on the tunnel's page. A CA that was never added must be added, and one that is revoked or expired must be replaced. Do this before the local test below, which never consults the tunnel. The only time to omit it is when the CA was added earlier in the same task.

**Does the certificate verify against the CA?** Using OpenSSL 3, run this where `ca.crt` and `tls.crt` are kept, swapping in the hostname of one of your routes:

```bash
openssl verify -CAfile ca.crt -no-CApath -no-CAstore -x509_strict -purpose sslserver \
  -auth_level 2 -verify_hostname docs.abc123.tunnel.anthropic.com tls.crt
```

The expected output is `tls.crt: OK`. Trust is one of three checks, alongside hostnames and key, and a certificate passes only with all three. When any result is missing, hold both the CA and server certificates against the certificate requirements and issue a server certificate that passes. Running these checks on every certificate before deployment catches an untrusted one before it reaches the proxy.